The backup script for a hiking-trail conditions agent was written on one machine and will be run on another, where a different build of the database dump program is installed. Its maintainer assumes that any version will produce a usable backup.

On Kubernetes, self-hosted Claude Managed Agents upgrades require `pg_dump`, and its version matters. It has to share the major version of the database server, which is 16 or later. With a mismatch a restore can fail, and a restore may be what a rollback depends on, because the upgrade's schema migration can't be undone.

Before the upgrade, the maintainer compares the two major versions and confirms that `pg_dump` can connect to the database from the machine that runs the upgrade. In the default install, the password for that connection is kept in the `cma-server-db` Secret.